**Q: Do `web_search` and `web_fetch` each get their own top-level entry in `tools` for a Claude Managed Agents research agent, or how is that laid out?**

Both are switched on inside a single entry, the `agent_toolset_20260401` toolset. Its `configs` list takes one object per tool, identified by name. With the Python SDK, pass this to `client.beta.agents.create` (beta):

```python
tools=[{
    "type": "agent_toolset_20260401",
    "default_config": {"permission_policy": {"type": "auto"}},
    "configs": [
        {"name": "web_fetch", "enabled": True},
        {"name": "web_search", "enabled": True},
    ],
}],
```

`default_config` sets the toolset's default permission policy, `auto` in this case. If the agent is a multiagent coordinator with a `{"type": "self"}` roster entry, the copies it spawns have the same tools, so they can search and fetch as well. A separately defined worker agent uses only the `tools` in its own definition.